An auction house's cataloguing tool lists Claude Managed Agents (beta) records with two pieces of code. The first request goes through a wrapper that asks for newest first. The background prefetcher that loads later pages has its own default of oldest first. Page one loads, and every prefetch fails with HTTP 400.

The cause is the cursor. On Managed Agents list endpoints that support sorting, the `order` query parameter takes `asc` or `desc`, and the cursor returned in `next_page` encodes the `order` of the request that produced it. Reusing that cursor with a different `order` returns 400.

```
?order=desc                    returns a next_page cursor
?order=desc&page=<cursor>      accepted
?order=asc&page=<cursor>       400
```

The fix is to pick `order` once per listing and hand the same value to the prefetcher for as long as it reuses that listing's cursors.